The Enterprise AI Transformation Guide for Retail is a guide from Anthropic, written for retail leaders and published on claude.com. It presents a structured approach to adopting AI in a retail business. Anthropic says it developed that approach while working alongside retail leaders, and it names Shopify, L'Oréal, and Lotte Homeshopping as examples of those companies. The guide is listed as a 34-minute read.